**I run sales ops and have seen plenty of tools that find leads and then leave the follow-up to us. Is the Common Room connector for Claude read-only like that?**

No, it takes actions as well as reading data. Common Room's listing in the Claude marketplace says the connector can enroll contacts in sequences or campaigns, add them to call lists, or export them to your CRM. After any of these steps it can check the result for every contact, so you can see the outcome person by person. For instance, you could have Claude enroll a group of contacts in a sequence and then ask it to report the result for each of them. One of the connector's listed tools is named `commonroom_enroll_in_sequence`.